Adding a Model Context Protocol (MCP) server to a Claude Code plugin starts with picking stdio, SSE, HTTP or ws and writing its configuration in `.mcp.json` at the plugin root. All file references then use `${CLAUDE_PLUGIN_ROOT}`, and required environment variables go in the README. A local test with `/mcp` follows. After that the author pre-allows MCP tools in relevant commands, handles authentication by OAuth or tokens, and tests error cases such as connection failures and auth errors. Describing the integration in the plugin README comes last. These nine steps form the implementation workflow of plugin-dev's mcp-integration skill.